**Q: Claude Code SDK: do queued commands ever show up as replayed user messages?**

They do, under one condition. Claude Code 2.1.19 added to the SDK the replay of `queued_command` attachment messages as `SDKUserMessageReplay` events. This happens when `replayUserMessages` is enabled.

Three identifiers are involved. `queued_command` is the kind of attachment message that gets replayed, `SDKUserMessageReplay` is the event it is replayed as, and `replayUserMessages` is the option that has to be on. The Claude Code changelog lists this 2.1.19 item with the `[SDK]` tag, marking it as an SDK change.